**An employee emailed asking why her Claude Enterprise cap is what it is. Can the API tell me where the number came from?**

Yes. Call the Spend Limits API's `GET /v1/organizations/spend_limits/effective` with an Enterprise Admin API key that has the `read:spend_limits` scope, find her row and read `source`. That field names the level her limit resolved from:

- `user`: a per-user override set on her
- `seat_tier`: the limit for her seat tier
- `rbac_group`: a limit inherited from her group
- `organization`: the organization-wide default

If you turn this lookup into a tool, allow for values beyond these four. Scope types are an open set, so code that meets an unfamiliar value should fall through to a default path and keep running instead of throwing an error.